**Three things to know before building storage for an EFS customer**

Gather the Region planned for the customer's Amazon Bedrock project, the platform's AWS account ID, and the two prefixes to watch. Storage for Enterprise Frontier Safeguards (EFS) goes in that same Region. The platform's ID, never the end customer's, fills `aws:SourceAccount` in the bucket and key policies. Event notifications on `review-cases/` and `review-notices/` keep Safety Cases, which the holder reviews, from being missed. The holder, either the company serving Claude or its customer, applies these on top of AWS's instructions when creating the S3 bucket and KMS key.